Sandboxing in Claude Code creates pre-defined boundaries within which Claude can work more freely, instead of asking permission for each action. Anthropic said on October 8, 2025 that it was shifting Claude Code to this approach. Its reason was a weakness in the permission-based model: constantly clicking "approve" slows down development and can lead to "approval fatigue", a state in which users might not pay close attention to what they are approving.